**Which beta header do I send to use tools with Claude? We call it through Amazon Bedrock, if that changes anything.**

You don't need one for tool use itself. Tool use left beta on May 30, 2024, and has required no beta header since. Being on Bedrock doesn't change the answer, because the move out of beta applied across the Claude API, Amazon Bedrock, and Vertex AI. If a sample or guide tells you to add a beta header just to enable tool use, it reflects the state of things before May 30, 2024, and you can leave that header out.